Compare the Claude API's Messages API list for effort, the control over Claude's token spending, with the 18-model list on Claude Models on Google Cloud, and one extra name turns up on the Claude API side. That model is also absent from the effort lists of Amazon Bedrock, Amazon Bedrock (bedrock-runtime), Claude Platform on AWS and both Microsoft Foundry hostings. It is Claude Mythos Preview, which is listed for effort on the Claude API alone.